**Scoping Anthropic's access to a single Cloud KMS key**

Access for Claude's customer-managed encryption keys (CMEK) is granted on the individual Google Cloud KMS key. In the Google Cloud console, select the key's checkbox on the key ring details page, open **Permissions**, and click **Grant access**. Confirm that **Resource** shows the key, since the key ring and project are the wrong scope. Enter `anthropic-cmek-client-us@gcp-anthropic-cmek-clients.iam.gserviceaccount.com` as the principal. Choose Cloud KMS CryptoKey Encrypter/Decrypter, click **Add another role**, select Cloud KMS Viewer, and save. Their IAM names are `roles/cloudkms.cryptoKeyEncrypterDecrypter` and `roles/cloudkms.viewer`.